Two Spanish-speaking students join Mrs. Delgado's class the day after Claude built her three reading handouts at Levels A, B and C. She starts drafting a long new prompt that repeats every instruction from the beginning.

That repetition isn't needed. In the same Claude Cowork conversation, her rules for each version are already stated, and Claude Opus 5.5 keeps to those earlier rules while adding a new version. A fourth handout takes one line:

```
Add a Level A-EL version: same as Level A, with a glossary box of the five key terms in both English and Spanish, and one labeled-diagram question instead of question 3.
```

The prompt names the version to start from, Level A (below grade), and states only what differs: the bilingual glossary and the swapped question.